**My understanding is that the margin step in the earnings-analysis skill covers both gross and operating margin and wants reasons, not just direction. Correct?**

Yes. Step 7 of the workflow for this skill, which belongs to the earnings-reviewer plugin in Anthropic's financial-services repository, is a profitability analysis. It asks whether gross margin went up or down and why, then asks the same two questions of operating margin. The step also identifies the key drivers, and it names four to consider: pricing, mix, costs and leverage. Its final item looks ahead, calling for an outlook on margins going forward.